**A planning conversation about evaluating a Claude shopping assistant**

Two engineers discuss how to measure their application, which is built on the Claude API, before a prompt rewrite.

**Ines:** The assistant has six flows, including search, returns and recommendations. I sketched one suite that scores all of them together.

**Tomas:** Six flows means six evals. The rewrite touches returns, so we build the returns eval and stop.

**Ines:** Then I'll choose an eval framework and convert our sample conversations to its schema.

**Tomas:** We can skip that. An eval is a set of inputs, a way to run the app on each one, and a way to grade each output. None of it requires a framework, a reorganized repository or a particular input schema. We already use pytest, so the eval can live there and adapt to our code.

**Ines:** For inputs I could export last week's production chats tonight.

**Tomas:** Not yet. Once inputs come from production traffic, the retention and PII questions stop being optional, and they get answered before the export. Asking after the file is committed is the wrong order.

**Ines:** Understood. For tone and helpfulness I planned a model judge, a language model scoring replies against a rubric. Can we freeze the rubric once it reads well?

**Tomas:** Not on reading alone. Judges like that are convenient and usually sensible, but they can be gamed, and they sometimes fixate on surface features. The product owner should look through graded examples first. The rubric gets locked only after a person has seen how the judge actually scores our replies.